**A command that works for a coworker but not for me**

Hannah watched a teammate type `/workflow-authoring` in Claude Code during a screen share. On her own laptop it is not available, though `/debug` and `/code-review` are, and she wonders whether her install is broken.

The likely explanation is a feature dependency. `/workflow-authoring` is one of Claude Code's bundled skills, the prompt-based skills that ship with the tool. Most bundled skills are available in every session, which is why Hannah has the others. A few depend on a specific feature, and `/workflow-authoring` is an example: it is available only when dynamic workflows are enabled.

Hannah should check whether dynamic workflows are enabled in her setup, since the skill is not offered without them.